The client assertion is correct, the refresh token hasn't expired, and the refresh is still rejected. In the beta for signing in with Claude, a likely place to look is the app's **Permissions** tab, because a refresh can fail while **Offline access** is disabled there. Re-enabling it brings back every refresh token that was still valid. The error code in this situation is `invalid_client`, identical to the one returned when a client assertion fails.